**Three levers, one sum**

Fewer turns, faster tools and faster tokens are the three ways to make a commerce agent finish a task sooner, but they sometimes pull against each other, so the total is what a team should optimize. For faster tokens, the method is to sweep the eval suite and pick the model and configuration from the results. The total adds up, across all model turns, the time to last token and the tool processing time. Anthropic's "A guide to the anatomy of effective commerce agents" calls it task completion latency.